A copywriter at a candle shop has a habit: she tries product-blurb prompts in the Claude Console, shares the best one with the developer, and relies on the browser to keep her drafts. The developer is about to attach the company's own encryption key to that workspace and wants to warn her about changes.

She is using the Playground in the Claude Console. In a workspace that uses a customer-managed encryption key (CMEK), two Playground features are turned off: **History** and **Share**. New prompts and responses also aren't saved in the browser.

Once the key is attached, she should copy any prompt or response worth keeping into a document of her own, and pass prompts to the developer some other way than **Share**. The change applies to workspaces that use the customer's key.